The Scholar Gateway integration (Beta), which gives Claude access to Wiley research articles, requires a Wiley subscription. The path depends on the customer. Existing subscribers to Wiley journals need to upgrade their subscription after a trial period in order to allow AI access. New subscribers need to subscribe, subject to a trial period. Wiley's MCP Server Documentation has more details on gaining access.